**Q: Which virtual machine software does Anthropic officially endorse for running the computer-use-best-practices quickstart?**

None is endorsed. The README of the computer-use-best-practices quickstart in anthropics/claude-quickstarts says to run the agent inside a disposable macOS VM, and it names two tools that support macOS guests: UTM (https://mac.getutm.app/) and Parallels (https://www.parallels.com/). The authors say they use these tools internally for this purpose. They also state that they are not affiliated with either project or company in any way and do not endorse UTM or Parallels over alternatives. The advice itself concerns the setup: a throwaway macOS virtual machine, because the agent controls the mouse, keyboard and screen.